**Any tips on what to tell the evaluator? I'm writing my first grader prompt.**

The example evaluator prompt in the Claude Cookbook's evaluator-optimizer recipe (December 2024), where one LLM call reviews another's output in a loop, does three things. It lists explicit criteria, it limits the model to evaluating, and it sets a strict bar for passing. The criteria read:

```
Evaluate this following code implementation for:
1. code correctness
2. time complexity
3. style and best practices
```

Next, the prompt tells the model that it should be evaluating only and not attempting to solve the task. The passing rule follows:

```
Only output "PASS" if all criteria are met and you have no further suggestions for improvements.
```

Under that rule, meeting every criterion isn't enough for PASS if the evaluator still has a suggestion to make.